# Questions and answers on the `anthropic_beta_deployment` data source

**What does it read?**
It reads a Claude Managed Agents deployment for the Anthropic Terraform provider, `anthropics/anthropic`, which is in public beta. A deployment is a configured instance of an agent. It binds that agent to an environment, credentials, initial events and an optional schedule, which is everything needed for autonomous running.

**Does `managed-agents-2026-04-01` have to be listed in `betas`?**
No. That value is always sent in the `anthropic-beta` header. The optional `betas` argument is for further values, which go out in addition to that one and to the provider's `betas`.

**Can the agent respond to messages during tool calls?**
The read-only `async_tools` attribute answers this. It states whether the agent can keep working and respond to messages while its tool calls run, for each session created from the deployment. Its nested attributes are `enabled` and `disabled`.

**Is a budget amount of "50" fifty dollars?**
No, it is fifty cents. The budget is a per-session spend ceiling, and `budget.limit.max_list_cost.amount` counts minor units of the currency, so $25.00 appears as "2500".

**Why is the amount a string?**
A string rules out float rounding. The format is an integer decimal string without leading zeros.

**Which currencies can appear?**
Only `USD` is currently supported in `budget.limit.max_list_cost.currency`, which holds an uppercase ISO-4217 code. The accepted set is closed, and it expands only when a new currency is priced.